**Q: Where do nonconformance reports (NCRs) end up in the claude-for-manufacturing plugin's consolidated dataset, and does anything verify that they cite the right part?**

An NCR export lands on the `ncrs` tab, one row per NCR, with NCR ID, found at, description verbatim, status and customer, joined on production work order, part and lot. The NCR-to-work-order check runs on this tab. It compares the NCR's part with the part the ERP holds for the work order the NCR cites, and it compares the NCR's date with that work order's first recorded output. The `ncr-writeup` and `root-cause-capa` skills still read the raw NCR export for the record as written; they consult the tab to learn whether its part label can be trusted.